Somewhere in any pile of 400 scanned ship manifests, a genealogy site's developer expects one that trips up its reader. She wants the other 399 indexed anyway, along with an honest note about which one was skipped.

Her agent uses dynamic workflows in Claude Managed Agents (beta), so it writes the workflow for each run from its `system` prompt. Failure handling is requested there. The wording for a contract-review agent is:

```text
One agent failing must not fail the run. List a contract whose agent failed as not covered.
```

She rewords it for her domain:

```text
One agent failing must not fail the run. List a manifest whose agent failed as not covered.
```

The first sentence asks for a workflow that carries on past a single failure. The second makes the gap visible in the results, so her team knows which manifest still needs indexing.